**Q: Wasn't the Bun example in Anthropic's migration guide a port from Rust to Zig? I want to read it before we attempt a big migration ourselves.**

The direction was the reverse: Bun's port went from Zig to Rust, and Anthropic describes it as a million-line port. It appears in "How Anthropic runs large-scale code migrations with Claude Code", an article dated July 16, 2026. The article is a step-by-step guide to running large code migrations with AI agents, and Bun's Zig-to-Rust port is included in it. A port, in this sense, is the move of a codebase from one programming language to another.